Screenshots of an eval report for a knitting-pattern explainer are going into a team update, but one legend entry trails off in dots. The developer thinks about renaming the criterion everywhere in his Claude API test results to something shorter.

Renaming is unnecessary. A hillclimb/v2 `Metric` (a criterion that examples are graded on) has a required `id`, which is the key used in `scores{}`. The separate, optional `label` is the display text, and it falls back to the `id` when omitted, which is how a long key ends up in the legend. Space there is limited and longer text is truncated with an ellipsis, so labels should be 14 characters or fewer.

```json
{ "id": "stitch_count_matches_pattern", "label": "Stitch count", "kind": "binary" }
```

The scores keep their descriptive key, and the legend shows the 12-character label in full.